**Q: Done with our MCP tunnel on Claude Platform. Is uninstalling it enough?**

No, uninstalling is the first of three steps. To decommission an MCP tunnel on Claude Platform, where tunnels are in research preview, and remove all stored credentials:

1. Stop the tunnel stack. Run `helm uninstall mcp-tunnel -n mcp-tunnel` on Helm or `docker compose down` on Docker Compose.
2. Archive the tunnel from the **MCP tunnels** list in the Claude Console. Archiving invalidates the tunnel token and detaches the domain.
3. Remove the stored credentials. On Helm, delete the tunnel's Kubernetes Secrets. On Docker Compose, delete the `data/` directory.

Stopping at the first step leaves the archive and the credential cleanup undone, so work through all three.